**Word-by-word text after 200 bytes**

A developer watching a schema-constrained stream from the Claude API will see complete key-and-value pairs appear in turn, and will usually see a lengthy string field begin flowing word by word after its first 200 bytes. This is the normal streaming pattern of JSON outputs, the half of structured outputs that is configured with `output_config.format`. The word-by-word flow is typical and not guaranteed: on Amazon Bedrock, for example, a long string can show up all at once.